Claude Desktop on 3P, the desktop app that routes inference through a third-party provider, includes Chat, Cowork, projects, artifacts, memory, scheduled tasks, file upload, skills, plugins, connectors, and Code. Voice mode, Claude Security, and Claude Tag aren't available. Claude in Chrome works only with the Enterprise Admin Console. After the cutoff date, the last day users can access work in claude.ai, people moving from Claude Enterprise no longer have the Claude mobile apps or claude.ai.